**curl command for archiving a federation rule**

Q: Could someone paste a working curl for archiving a federation rule in the Claude API? I keep wondering what JSON goes in the body.

A: None. It's a POST with an empty body, and the rule's ID goes in the URL:

```bash
curl https://api.anthropic.com/v1/organizations/federation_rules/$FEDERATION_RULE_ID/archive \
    -X POST \
    -H 'Content-Length: 0' \
    -H 'anthropic-version: 2026-10-21' \
    -H "Authorization: Bearer $ANTHROPIC_API_KEY"
```

Set `$FEDERATION_RULE_ID` to the rule you want archived. Don't be misled by the variable name `$ANTHROPIC_API_KEY`: the Bearer value has to be an OAuth access token with the `org:admin` scope, for example from `ant auth login --scope org:admin`. An Admin API key is not accepted by this endpoint.